A product manager has ten minutes before a meeting and wants a one-glance picture of how big an events table is and what period it covers. The profile produced by the `/explore-data` skill, in the data plugin of anthropics/knowledge-work-plugins, begins with table-level metrics. These are the total row count, the column count with a breakdown by type, the approximate table size if it is available from metadata, and date range coverage, meaning the minimum and maximum of the date columns. The skill tells Claude to present the profile as a clean summary table grouped by column type: dimensions (categories), metrics (quantities), dates and IDs. The skill's example overview reads:

```
- Rows: 2,340,891
- Columns: 23 (8 dimensions, 6 metrics, 4 dates, 5 IDs)
- Date range: 2021-03-15 to 2024-01-22
```